Rule 1 of the funding-digest skill in the S&P Global plugin (anthropics/financial-services) is never to trust empty results without a fallback. It applies when `get_rounds_of_funding_from_identifiers` returns nothing for a company expected to have data. The first step is to try the legal entity name or `company_id`. The second, if the identifier pre-validation of Rule 0 was skipped, is to verify that the company exists in S&P:

```
get_info_from_identifiers(identifiers=["Company"])
```

An empty answer here too suggests the company may be too early-stage or not yet indexed.